**Separate endpoints for token callers?**

*Self-hosted Claude Managed Agents, single sign-on enabled. Do OIDC callers need special routes? And what shows up in the logs?*

No special routes. Any route that accepts the server API key, the server's shared key, also accepts a token from your OpenID Connect (OIDC) identity provider. Put it in this header:

```
Authorization: Bearer <token>
```

The server logs three things for every request that a token authenticated: `auth=oidc`, the `name` you gave the issuer in its `auth.issuers` entry, and the caller's subject, written as `sub=`. Searching the logs for `auth=oidc` after a test request is a quick way to check that sign-in works.